**Conversation shape of `query()` and the V2 Session API**

The V1 `query()` function in the Claude Agent SDK follows a single prompt flow: the prompt goes into the call, as in `query({prompt})`, and the messages come out of it. The V2 Session API, with its `unstable_v2_*` functions, supports multi-turn conversations. In TypeScript, a V2 conversation is held on a session object created with `unstable_v2_createSession`, which offers `send()` for sending a message and `stream()` for reading messages.